**First-use date and failing thinking blocks**

An AWS account that began using Claude on Bedrock in September 2026 gets a 400 error when resent Claude Haiku 5.5 thinking blocks fail the prefix check, meaning the content ahead of them changed, and `prefix_mismatch_behavior` isn't set. An account that began in July 2026 can see either the error or no error. Claude Fable 5.1, Claude Opus 5.5, and Claude Sonnet 5.5 follow the same rule. The dividing date is August 31, 2026, counted from first use of any Claude model on Amazon Bedrock or, per project, on Claude Models on Google Cloud (Google managed).